**The GLib main thread requirement in the Zoom Video SDK for Linux**

The GLib main thread is where every Zoom Video SDK call on Linux must be made, according to the partner-built Zoom plugin's command channel guide in Anthropic's knowledge-work-plugins repository. The rule covers all SDK calls, and the guide names `getCmdChannel()` and `sendCommand()` explicitly as included. Calling an SDK method from a `std::thread`, or from any other background thread, returns `ZoomVideoSDKErrors_Internal_Error`, which is error code 2.